**`claude-memory` notes in Claude for M365**

`claude-memory` is the local store where Claude for M365 holds memory notes. A note stays until it is deleted or the browser profile is wiped. Claude can delete a note, for example when the user asks it to forget something. Each time Claude saves a note, the chat displays a notice with an Undo button, which removes the note or restores its earlier text. The add-in has no setting for viewing or deleting notes, and deleting saved conversations leaves notes in place.